`backend` and `created_by` are two nested objects in the example memory store returned by the beta archive endpoint for Claude Managed Agents on Amazon Bedrock, `POST /anthropic/v1/memory_stores/{memory_store_id}/archive`. In that example `backend` has the type `managed`, and `created_by` identifies an AWS IAM role by its `arn` and `role_id`, with the type `role_actor`:

```json
{
  "backend": {
    "type": "managed"
  },
  "created_by": {
    "arn": "arn:aws:iam::111122223333:role/ExampleRole",
    "role_id": "AROAEXAMPLEID",
    "type": "role_actor"
  }
}
```